Form numbers such as CLM-204 and CLM-POL-9, and a $10,000 threshold for a sworn Proof of Loss on first-party claims, look like an insurer's procedures, but they are invented. They come from a made-up internal manual for adjudicating auto claims at "Acme Insurance", whose depreciation rates and labor caps are equally illustrative and do not reflect real insurance rules. Anthropic's claude-cookbooks repository on GitHub (anthropics/claude-cookbooks) stores this manual as sample data at `cost_optimization/assets/policy_manual.md`.